**Considerations to review before Claude SSO setup**

Single sign-on (SSO) setup for Claude Team plans, Enterprise plans and Claude Console organizations begins with preparation rather than configuration. An organization should first understand parent organizations, determine which setup path applies to it, and complete any prerequisite steps, such as merging organizations. Anthropic covers these topics in the Claude Help Center guide "Important considerations before enabling single sign-on (SSO) and JIT/SCIM provisioning."